**Threat model: the two tokens of a Claude Enterprise MCP tunnel under TLS interception**

Two credentials matter when an MCP tunnel stack reaches Anthropic through an HTTP forward proxy that intercepts TLS: the setup token, which appears in the setup component's requests, and the connect token, which the proxy can read when it inspects the tunnel client's connections. An intercepting proxy leaves you with two configurations, and they differ in which tokens it can read.

| Configuration | Setup token | Connect token | Tunnel hostnames |
| --- | --- | --- | --- |
| Exempt the tunnel client | Readable | Hidden | The proxy sees only the setup component's requests |
| Inspect all connections | Readable | Readable | Readable |

*Exposure of the setup token.* Neither configuration protects this token, because the exemption covers the tunnel client and leaves the setup component inspected. Whoever holds the setup token can add a certificate authority (CA) to the tunnel or revoke one.

*Exposure of both tokens.* A party with the setup token and the connect token together can impersonate the stack's own proxy, `mcp-proxy`. Full inspection puts both within the forward proxy's reach, so choose it only when you trust that proxy with both, and revoke the setup token after setup.

*Cost of the exemption.* Hiding the connect token requires an inspection exemption for two hostnames. Connections that use the exemption carry no Tenant Restrictions header, which means that Tenant Restrictions, the network-level access control, don't apply to them.

An organization that wants the connect token out of the proxy's view accepts that gap in Tenant Restrictions. An organization that inspects everything accepts that one device can read both tokens.